An airline crew-layover app on Claude Opus 5.6 strips out any opening sentence that matches a saved list of phrases, and the list keeps growing. Those sentences are normal. When tools are available in the Claude Messages API, Claude often tells the user what it is about to do before making a call. Asked for the weather and the time in San Francisco, it might begin with "I'll help you check the current weather and time in San Francisco." and then emit a `tool_use` block, the structured request to run a tool.

The remark helps a flight attendant see what the assistant is working on and makes the exchange conversational. Its phrasing and approach change from one reply to another, so phrase matching will keep failing. The app should display the `text` block like any other assistant text, and base its logic on the `tool_use` block.